Turning off anonymous telemetry in the web best-practices plugin backed by the Google Chrome team takes one setting:

```
DISABLE_TELEMETRY=1
```

As for connectivity, the plugin's listing in the Claude marketplace claims fully offline operation, without any calls to external APIs. Both the setting and the offline claim apply to Modern Web Guidance.